Lucía, a business analyst, has finished a requirements document for a warehouse app and stored it in Confluence. The developers cannot plan from prose; they want an ordered set of work items in Jira.

The skill for this in the Atlassian MCP plugin for Claude Code is:

```
/spec-to-backlog
```

It converts Confluence specs into structured Jira backlogs, so it starts where Lucía's document lives and ends where the developers plan. The plugin's Claude marketplace listing describes the workflow as turning specification documents into organized backlogs with proper Epic hierarchies, an Epic being a parent item with child tickets under it. After connecting her Atlassian Cloud account, Lucía can use the skill or ask in natural language with the listing's example, "Convert this spec document into a backlog with an Epic and child tickets".